`brainstorm-opinion` is a skill in TechWolf's Content Studio plugin on the Claude plugin marketplace. It generates ideas for opinion pieces from recent LinkedIn posts, meaning those from the last 30 days. The listing recommends it for requests to find opinion topics, brainstorm article ideas, or cross-pollinate content between LinkedIn and opinion pieces.